**How much jitter delays a recurring Claude Code task**

Jitter, the timing offset on Claude Code's session-scoped scheduled tasks, starts each run of a recurring task late by up to half the gap to the next run, with a ceiling of 30 minutes. A task that runs every five minutes is the exception to this rule.

| Schedule | When each run starts |
| :- | :- |
| Every 10 minutes | 0 to 5 minutes late |
| Every 30 minutes | 0 to 15 minutes late |
| Every hour, or less often such as daily | 0 to 30 minutes late |